SKILL.md should stay under 5,000 words, according to Anthropic's "The Complete Guide to Building Skills for Claude." The limit is part of the guide's advice on optimizing the file's size when a skill seems slow or responses degrade. The same advice says to move detailed docs into the `references/` folder and to link to those references instead of including their content inline.